# Tool Annotations in MCP Servers

The mcp-builder skill in Anthropic's `anthropics/skills` GitHub repository includes a reference on best practices for MCP servers. An MCP server offers tools to the clients that connect to it, and the reference advises giving those tools annotations, values that help a client understand how a tool behaves. It lists four annotations, and every one is a boolean.

`readOnlyHint` states that the tool does not modify its environment. Its default is false, so a tool is not marked read-only unless the value is set.

`destructiveHint` states that the tool may perform destructive updates. Its default is true.

`idempotentHint` states that repeated calls with the same arguments have no additional effect. Its default is false.

`openWorldHint` states that the tool interacts with external entities. Its default is true.

The defaults split evenly, with two false (`readOnlyHint`, `idempotentHint`) and two true (`destructiveHint`, `openWorldHint`). Read together, they describe a tool that is not marked read-only, may make destructive updates, is not marked idempotent and interacts with external entities.

One warning covers all four values. In the reference's words, "Annotations are hints, not security guarantees. Clients should not make security-critical decisions based solely on annotations." A client that sees `readOnlyHint` set to true, or `destructiveHint` set to false, has received a description of the tool's behavior. That description should not be the only basis for a decision on which security depends.